Insights, summaries, reports, comparisons and recommendations are the five kinds of output claimed by one Claude marketplace listing, which invites users to "Go beyond search" to produce them. It states that they rest on three things: trusted scientific data, provenance and workflow context. The listing making this claim is Revvity Signals AI, which gives natural language access to the Signals electronic notebook.